Employment Legal, one of Anthropic's practice-area plugins for Claude, covers hires, terminations, worker classification, leave deadlines, and investigations, and drafts policies with state-specific rules built in. Privacy Legal, from the same set of 12, reviews DPAs (data processing agreements) against a team's playbook and triages PIAs and DPIAs (privacy and data protection impact assessments). It also prepares responses to DSARs (data subject access requests) within statutory timelines and flags gaps between written policy and actual practice.